**Why would a cut-off answer be harmless but a cut-off tool call dangerous? Both just ran out of room.**

They differ in what happens next. In the Claude TypeScript SDK's streaming beta tool runner, a text-only answer that hits `max_tokens` ends the loop, and the runner returns the shortened text as the final message. Nothing executes, so no guard is needed.

A tool call leads to your code running. An input cut off mid-stream can still satisfy the schema, so validation won't necessarily block it, and `@anthropic-ai/sdk` releases before 0.121.0 run that turn's tools anyway. Your function could then act on partial arguments.

That's the reason to read `stop_reason` after `finalMessage()` on every turn. If the message contains a `tool_use` block and the reason is neither `tool_use` nor `pause_turn`, stop before the runner proceeds.